**Stop reasons beyond `tool_use` in a hand-written Claude agent**

Stop reasons are the values of `response.stop_reason` that report why a Claude API response ended. A basic tool loop with thinking checks only for `tool_use` and treats every other value as the end of the turn. Before production, that loop has to handle the remaining stop reasons, `max_tokens` among them, and it needs a ceiling on how many requests one turn can send. Developers who prefer not to maintain the loop themselves can use the tool runner, which runs the same loop on their behalf.

```python
# Python SDK: the minimal check, which needs more cases for production
if response.stop_reason != "tool_use":
    break
```